A product designer is sketching an interface for a team of AI agents and wants an example in which the person at the keyboard can watch the agents work and step in. The Deal Desk workshop app, Anthropic's chat-first sample built on the Claude Managed Agents API, offers one. Its UI streams every event from the session. The user can confirm gated tool calls, meaning tool calls that wait on the user's confirmation. The user can also define outcomes inline, right in the chat. Because Deal Desk's coordinator agent delegates to four research sub-agents, the UI lets the user tab into each sub-agent's thread. The UI code lives in `components/ChatPanel.tsx`, `SessionRail.tsx` and `ai/*`.